Wedding photographer Amara has just finished a shoot and wants to bill the couple from her phone without filling in a form field by field. She also wants to look over the amounts before anything reaches them.

In MakeBox's Invoices & Payments for GoHighLevel plugin for Claude, the send-invoice skill handles this. It prepares one invoice from a plain request and lays out the customer, the lines, the total and the due date for the user to check. After approval, it sends the invoice from GoHighLevel by email or SMS. The skill is meant for requests where someone says invoice, bill or charge. Amara can write something like "invoice the couple for the wedding shoot," review the customer, lines, total and due date, and approve it. Only then does the invoice go out from GoHighLevel.